**Q: Do I need to opt in before slides in Claude Desktop on 3P can play YouTube videos?**

Usually not. The boolean key `artifactsEmbeddedVideosEnabled` ("Allow embedded videos in artifacts", since version 20.3155.0) is on unless set to `false`. Claude for Government reverses that default: there it is off unless set to `true`. The key lets artifacts play videos from YouTube, Vimeo, Loom, and Google Drive, and each player loads straight from its site. When it is off, a slide links to the video instead.

Two more conditions apply where Claude runs on people's computers. The `disableNonessentialServices` key turns videos off too, and an organization under HIPAA gets none. If slides show links where you expected players, check those along with the key itself.